**Any way to see my Idira SWA token's `iss` and `sub` without running a script on the host? Python isn't an option there.**

Let the Claude Console show you. Make a test call to the Claude API from the workload, then open the **Authentication events** tab and read the claims there. The call causes a Workload Identity Federation exchange, in which the workload presents its JWT-SVID, the short-lived token issued by Idira Secure Workload Access, and the tab shows that exchange. If Claude replies but no exchange appears, the SDK used another credential, so unset `ANTHROPIC_API_KEY` and `ANTHROPIC_AUTH_TOKEN` and retry. Don't fall back on a web-based decoder, because the JWT-SVID is a live credential.